To learn which advisor model a session's primary thread can consult, a Terraform user reading agents through the Anthropic provider's `anthropic_beta_agents` data source looks for the advisor model id. That id is a read-only String named `model`, found in the `enabled` block of the advisor setting:

```text
items.multiagent.multiagent_20261001.advisor.enabled.model
```

The setting that contains it, `advisor` under `multiagent_20261001`, is the one that reports whether the primary thread can consult such a model at all.